# Troubleshooting: Claude Tag can't reach a connected service

These entries apply to Claude Tag sessions in an Anthropic-hosted environment.

**The service rejects callers from unknown IP addresses.**
Requests from Claude originate on Anthropic's network. When a data warehouse, internal API or GitHub organization filters by source IP, Anthropic's outbound addresses have to be on its allowlist. Take them from Anthropic's published list of outbound IP addresses, and check that list when you create the rule.

**The service has no route from the internet.**
A connected service has to accept traffic from the internet, though you may narrow that traffic with an IP allowlist. Something that is reachable only inside your private network can't be connected from an Anthropic-hosted environment. PrivateLink, VPC peering and similar private networking are not supported.

**The service speaks only SSH or a database's native wire protocol.**
Agent Proxy, which carries Claude's requests to your services, handles only HTTP and HTTPS in this environment. A service that answers on another protocol alone can't be connected as it stands. Put an HTTP API in front of it and connect to that API.

**BigQuery or Google Cloud requests are blocked even though the addresses were added.**
Check whether the Google Cloud project uses VPC Service Controls. If it does, an IP-based access level won't admit Claude's requests, whether they arrive through a BigQuery connection or a Google Cloud identity. Add ingress rules for the BigQuery connection or the Google Cloud identity instead.